Failures in a Claude API batch sort into two piles: requests that need correcting first, and requests hit by a server error that can safely be retried. Validation errors go in the first pile and are recognized by the type `"invalid_request_error"`; every other type goes in the second. For `"errored"` results of the Message Batches API, Python code using the Anthropic SDK reads that type from `result.result.error.error`. Here `batch_id` is the batch's `id`.

```python
import anthropic

client = anthropic.Anthropic()

needs_fix, can_retry = [], []
for result in client.messages.batches.results(batch_id):
    if result.result.type == "errored":
        if result.result.error.error.type == "invalid_request_error":
            needs_fix.append(result.custom_id)
        else:
            can_retry.append(result.custom_id)
```